Searching Anthropic's list of model-specific prompting guides, an engineer at a wind-turbine monitoring company finds no title with "Mythos" in it. Her maintenance-log analyser runs on Claude Mythos 5.1, and she has started writing her own notes on the assumption that no guidance exists.

The guidance does exist, under the Fable name. Each prompting guide for a Claude Fable model also applies to the Claude Mythos model with the same version number:

| Model in use | Guide to read |
| --- | --- |
| Claude Mythos 5.2 | Prompting Claude Fable 5.2 |
| Claude Mythos 5.1 | Prompting Claude Fable 5.1 |
| Claude Mythos 5 | Prompting Claude Fable 5 |

She should read "Prompting Claude Fable 5.1" first, because it matches Claude Mythos 5.1, and then apply the general techniques in the "Prompting best practices" guide.